**Q: Translated my Claude error handling line by line from Python into TypeScript. What will a literal translation get wrong?**

Two things. First, `APIStatusError` is Python's class and the Anthropic TypeScript SDK doesn't have it, so the final fallback becomes `Anthropic.APIError`. Second, the network check has to move up. In TypeScript, `APIConnectionError` is a subclass of `APIError`, so an earlier `instanceof Anthropic.APIError` test would match connection failures too. Python can leave the connection clause last because the class is a sibling there.

The TypeScript order is `NotFoundError`, `RateLimitError`, `APIConnectionError`, then `APIError`:

```typescript
if (err instanceof Anthropic.NotFoundError) {
  // 404
} else if (err instanceof Anthropic.RateLimitError) {
  // 429
} else if (err instanceof Anthropic.APIConnectionError) {
  // network failure
} else if (err instanceof Anthropic.APIError) {
  // any other API error
}
```